Keeping a workspace's Sealed Safety Data inside a cloud account that you control is possible through the Enterprise Frontier Safeguards beta, and the feature that does it is called customer-owned storage. You supply the bucket, link it through the Claude Console, and finish by checking that the data shows up there. Choose the Anthropic organization with care, because an Amazon S3 bucket becomes tied to one organization the first time it is used. Plan as though that tie can never be undone.